**I'm staring at "Auto-register" and "Bring your own client" for a managed MCP server in Claude Desktop and honestly can't tell which one my vendor needs. Is there a quick way to decide?**

Check the identity provider's documentation. If it has you create an OAuth app, client, or integration and copy its client ID, choose **Bring your own client**. Otherwise, start with **Auto-register (dynamic client registration)**, where Claude Desktop registers itself as a client.

With **Bring your own client**, the client secret is a separate question. You need it when two things are both true: the client you created comes with a secret, and the identity provider offers no public or PKCE-only client type.